`manifest_version` and `id` both appear on a plugin version in the Claude Enterprise Plugins API, and they are not interchangeable. `manifest_version` is a version string such as `"1.5.0"`. `id` begins with `pluginver_`, as in `pluginver_01Jd5sK2nQ8wE4rT6yU1iO3p`, and it is the value that URL paths and `served_version_id` use. A `{version}` path value missing that prefix returns `400`, except for the literal `latest` on endpoints that allow it. A prefixed value that matches none of the plugin's versions returns `404`.